**Stopping an action when the check itself crashes**

Priya maintains a deployment agent. Before the agent acts, a callback she wrote consults her team's list of frozen services. When that lookup throws, she wants the action stopped, so she has wrapped every callback in its own error handling.

The Claude Agent SDK for TypeScript has a field for this. Version 0.3.317 added `onFailure` to hook matchers, the entries that hold a hook event's callbacks in `hooks`. With the value `"block"`, a hook that throws or returns invalid output blocks the action.

```ts
{ hooks: [checkFrozenServices], onFailure: "block" }
```

Here `checkFrozenServices` is Priya's own callback. The same version also added a warning message in the stream when a hook callback fails, so her app can see the failure as it reads messages. Since version 0.3.327, a matcher's `hooks` must be an array.